Parse-before-check is a pattern that the Default Attack Surface Reduction stage of Anthropic's Claude Security plugin tells Claude to look for when finding candidates. It occurs when input is parsed or verified before the code checks whether that input type is enabled in configuration. If parsing comes first, everything the parser touches is attack surface even when the feature is off.